A people operations lead at a startup begins setup from inside a project folder, while her handbook is in Downloads. The `cold-start-interview` skill of the claude-for-legal `employment-legal` plugin checks for this before its orientation. If the working directory is inside a project rather than the home directory, the skill tells Claude to warn her once that the plugin may be project-scoped, which means it can read only files in that directory. To have documents read from elsewhere, such as Downloads, Documents or Dropbox, she would install it user-scoped, as QUICKSTART.md describes. Claude asks her to confirm before proceeding. She can continue with project scope and move files such as the handbook into the folder, or pause to reinstall user-scoped. If the working directory is her home directory, the check is skipped silently.